Hotel guests message a concierge bot throughout a week-long stay, and the transcript keeps growing. The chain's developer builds on Amazon Bedrock and is choosing between Claude Sonnet 5.5 and Claude Sonnet 4.6.

Threshold compaction would let the API summarize older messages once input tokens hit a trigger (150,000 by default). On Amazon Bedrock it is a beta feature offered through the Messages API only, enabled with a `compact_20260112` edit in `context_management.edits` and the `compact-2026-01-12` beta header. The supported models there are Claude Fable 5.1 and 5, Claude Mythos 5.1 and 5, Claude Opus 5.5, 5, 4.8 and 4.7, Claude Sonnet 5.5 and 5, and Claude Haiku 5.5.

That settles the choice in favor of Claude Sonnet 5.5, as Claude Sonnet 4.6 is missing from this list. Amazon Bedrock (bedrock-runtime) is a separate entry with a different set of models.